The coordinator of a museum archive uses a Claude prompt to summarize donor letters and keeps finding details that appear in no letter. An answer the document doesn't back up is called an unsupported answer, or a hallucination. Claude Academy's Introduction to Evals course lists five standard ways to make these rarer:

- Let the model say "I don't know."
- Have it quote before answering.
- Have it cite back to the document.
- Add a verification pass, a second request that checks the first.
- Restrict outside knowledge, so it answers from the document alone.

The first three are the basic steps for reducing hallucinations. The coordinator doesn't have to adopt all five. The course's own example picks two, starting with the one that fills the gap found by reading the failed cases.